**Q: Blank Python file, goal is Claude calling a tool. What goes at the top, and why do the samples import `json` when the SDK already talks to the API?**

Three statements set up a tool-using program with the Anthropic Python SDK:

```python
import json

import anthropic

client = anthropic.Anthropic()
```

The constructor needs no arguments here, since the client reads its key from the `ANTHROPIC_API_KEY` environment variable. The `json` module is for your side of the exchange. After your code runs the tool, it serializes the output into the `content` of the `tool_result` block that goes back to Claude:

```python
{"type": "tool_result", "tool_use_id": tool_use.id, "content": json.dumps(result)}
```

`result` is the tool's output, and `tool_use` is the block in which Claude requested the call.